The funding-digest skill in the S&P Global plugin treats dates as required content. Its final PowerPoint slide has a deal table, and that table must always show both the announcement date (when the round was publicly announced) and the close date (when the round officially closed). If only one of the two is available, the slide shows that date and marks the other as "—".